fal is a generative media platform, described on its Claude Marketplace listing as a platform "for creating and scaling AI image, video, audio, and 3D applications." The listing files fal under the category "Generative media platform" and labels it "Powered by Claude." The four kinds of media it covers are images, video, audio and 3D. A creative agent called fal Agent is built on this platform.